Before choosing a C# client for Claude on Amazon Bedrock, check which endpoint the application calls. Calls to the `InvokeModel` API on `bedrock-runtime` go through `AnthropicBedrockClient`, given either explicit credentials or `AnthropicBedrockCredentialsHelper.FromEnv()`. Calls to `bedrock-mantle` go through `AnthropicBedrockMantleClient`, which can optionally be configured with a `MantleAwsClientOptions` object. Both clients ship in `Anthropic.Bedrock`, a separate NuGet package of the Anthropic C# SDK.